**`external_storage.create` in the Python SDK: arguments and result**

`external_storage.create`, under `client.beta.organization`, registers a customer's Amazon S3 bucket for Enterprise Frontier Safeguards (EFS) on Claude Platform. Pass it `display_name`, `user_profile_id` (which can't be added later) and a `provider_config` of type `aws`. The returned object holds the ID in `storage.id` and the status in `storage.status.type`.

```python
import anthropic

client = anthropic.Anthropic()

storage = client.beta.organization.external_storage.create(
    display_name="Example Co retention",
    user_profile_id="uprof_011CZkZCu8hGbp5mYRQgUmz9",
    provider_config={
        "type": "aws",
        "account_id": "444455556666",
        "bucket_name": "exampleco-claude-retention",
        "region": "us-east-1",
    },
)

print(f"id: {storage.id}")
print(f"status: {storage.status.type}")
```